**Preinstalled runtimes and packages**

Preinstalled runtimes and packages are part of the cloud sandbox in Claude Managed Agents (beta). Each cloud session starts in a fresh Linux container that already has common languages, databases, and utilities, and you can choose extra packages to install. A self-hosted sandbox includes none of this by default. Its contents are whatever your worker provides, the worker being the program that you run to carry out the agent's bash and file tool calls.